Searching the web and reading pages from Claude without creating an account is possible with a marketplace plugin that combines three jobs: web search, web research and web scraping, all aimed at public pages. That plugin is Parallel, and its entry in the Claude marketplace sits at claude.com/marketplace/plugins/parallel.